Remote sessions, in the Claude Compliance API, are Cowork sessions that run in Anthropic-managed cloud environments. The endpoint named "List remote sessions" returns a list of them:

```
GET /v1/compliance/apps/sessions/remote
```

Its results span the organizations that the API key may read. Local sessions, the other kind covered by the Sessions endpoints, are listed through their own path.